The cache-read rate in prompt caching is a percentage of a model's base input price, and the percentage depends on the Claude model.

- **2.5%:** Claude Fable 5.2, Claude Mythos 5.2, Claude Fable 5.1, Claude Mythos 5.1
- **5%:** Claude Opus 5.6, Claude Opus 5.5, Claude Sonnet 5.6, Claude Sonnet 5.5
- **10%:** other models, such as Claude Haiku 4.5

Any cost calculation has to pick the percentage that matches the model in use.